The `modernize-verify` command of the code-modernization plugin for Claude Code counts a business rule as tested only when a test that ran and passed backs it. That happens in either of two ways. The rule id, such as `RULE-017` or `rule017`, is in the name of a passing test or of its class; or a test file names the rule on a line not marked skipped or pending and that file's class passed. A rule named only by a skipped, pending or failing test is "named, not run", a rule named only in the notes is "claimed", and neither is tested.